**How do I keep the migration from stalling in a Kubernetes upgrade?**

*Our self-hosted Claude Managed Agents database has grown large, and analysts sometimes leave queries open on it.*

Two precautions address this. Before upgrading the server chart, look at `pg_stat_activity` in your database and confirm that it shows no long-running query or transaction. Either one can block the migration, which is the schema change that the new release applies before it starts the server.

Then consider size. If the database is larger than a few gigabytes, add `--timeout 30m` to the server chart's upgrade so that Helm waits for the migration. Run it from the new archive's top directory:

```bash
helm upgrade cma-server kubernetes/server/chart --namespace cma-server -f cma-server-values.yaml --wait --timeout 30m
```